The Messages API is the only API listed for classifier refusals on Amazon Bedrock, Amazon Bedrock (bedrock-runtime), Claude Models on Google Cloud (Anthropic managed and Google managed) and Microsoft Foundry (hosted on Anthropic or hosted on Azure). Classifier refusals are the responses returned when a safety check declines a request. A second API, Managed Agents, is listed for them on the Claude API and on Claude Platform on AWS, in beta in both places and nowhere else.